Financial PowerPoints that once took hours took minutes with Claude Opus 4.6, with better attention to detail, spatial layout, and content structuring, according to Hebbia's CTO, Aabhas Sharma. A second customer described real-world tasks that had been challenging for Opus 4.5 suddenly becoming easy and called Claude Opus 4.6 "a watershed moment for spreadsheet agents on Shortcut." That assessment came from Nico Christie, Co-Founder and CTO of Shortcut AI. Anthropic published both statements on February 5, 2026.